Devon manages endpoints at an architecture firm. He added the team's create-a-machine setting to the Claude Code settings that the organization delivers from the server, and nothing appeared in Claude Desktop on any computer.

Desktop ignores `sshHostCommands`, the key that lets users create a remote machine and connect over SSH, in server-managed settings. Devon must set it on each computer, in Claude Code's mobile device management (MDM) policy or managed settings file. The policy is the `com.anthropic.claudecode` domain on macOS and the `HKLM\SOFTWARE\Policies\ClaudeCode` registry key on Windows. These steps are for users who sign in with a Claude account.

He uses the program's full path in `command` and deploys two entries. For Windows:

```json
{ "id": "devbox", "name": "Dev box", "command": "C:/Tools/acme-dev.exe create" }
```

For macOS and Linux:

```json
{ "id": "devbox", "name": "Dev box", "command": "/opt/acme/bin/acme-dev create" }
```